**What changes when a session message moves to another platform**

A script that posts a user message to a Claude Managed Agents session needs three kinds of edits to match Anthropic's example for another platform. The address switches among `api.anthropic.com`, `aws-external-anthropic.$AWS_REGION.api.aws` and `claude.googleapis.com` with its longer path. Credentials switch among an Anthropic API key, AWS SigV4 signing and a Google access token. The workspace is a header on Claude Platform on AWS and a path segment on Google Cloud (Anthropic managed). The payload of the beta Send Events request stays as on the Claude API:

```json
{"events": [{"content": [{"text": "Where is my order #1234?", "type": "text"}], "type": "user.message"}]}
```